**Q: I'm taking over operations for an MCP tunnel stack on Claude Platform. What's the ongoing upkeep for container images and monitoring?**

There are two recurring jobs for an MCP tunnel deployment on Claude Platform, where the feature is in research preview.

The first is keeping images current. Track new releases of the tunnel proxy so that you know when to update, and pin the images that you deploy by SHA-256 digest, the hash that identifies one exact image.

The second is log monitoring. Watch the logs that the tunnel stack produces and configure alerts for three kinds of signal: warnings, errors, and unusual traffic patterns. Note that warnings are on that list, so an alert rule that fires only on errors leaves out part of the recommended coverage.